At a bike-rental company, one agent looks up a customer's booking and a second agent issues the refund. An engineer planning to restructure these agents fears that after his change the refund agent might never receive the booking number, and that his tests would still pass.

The skill in Anthropic's single-agent-loop-kit names this failure a dropped handoff: the second agent never gets what the first one found. According to the skill, every change in its plan alters how agents hand work to each other, and a dropped handoff is the usual way such a change goes wrong. The eval catches it only on a chain, meaning a set of agents that run together, for which it has a task. So before any change, the baseline step checks that the eval has a task for every chain production uses.